# How to prepare Ubuntu 22/23 for the Zoom Meeting SDK

These steps follow the Meeting SDK Linux reference that ships in the partner-built Zoom plugin, a Claude plugin for building Zoom integrations kept in the GitHub repository anthropics/knowledge-work-plugins.

**1. Check the machine.** The reference lists Ubuntu 22+, CentOS 8/9 and Oracle Linux 8 as operating systems and x86_64 as the architecture. The build tools are cmake 3.16+ and gcc/g++ with C++11 support.

**2. Install the build essentials and the X11/XCB libraries.** The reference labels these eight libraries "required by SDK".

```bash
apt-get update
apt-get install -y build-essential cmake

apt-get install -y --no-install-recommends --no-install-suggests \
    libx11-xcb1 libxcb-xfixes0 libxcb-shape0 libxcb-shm0 \
    libxcb-randr0 libxcb-image0 libxcb-keysyms1 libxcb-xtest0
```

**3. Add the second group of libraries.** Seven more packages carry the label "Optional but recommended". They use the same two flags as the required group.

```bash
apt-get install -y --no-install-recommends --no-install-suggests \
    libdbus-1-3 libglib2.0-0 libgbm1 libxfixes3 \
    libgl1 libdrm2 libgssapi-krb5-2
```

**4. Install audio support.** The reference provides audio through PulseAudio. On Ubuntu the list holds seven packages: two libasound2 packages, three alsa packages and two PulseAudio packages.

```bash
apt-get install -y \
    libasound2 libasound2-plugins alsa alsa-utils alsa-oss \
    pulseaudio pulseaudio-utils
```

A CentOS 8/9 machine gets a shorter audio list from the same reference, made up of pulseaudio and pulseaudio-utils only.